To confirm the signature and provenance of an MCP tunnel artifact for Claude Enterprise, run two commands with cosign 3 or later, passing the same identity and issuer flags to each. The chart is shown here:

```bash
REF=us-docker.pkg.dev/anthropic-public-registry/charts/tunnel@<chart-digest>
set -- \
  --certificate-identity-regexp '^https://github\.com/anthropics/(mcp-gateway|tunnel)/\.github/workflows/publish\.yml@refs/heads/main$' \
  --certificate-oidc-issuer https://token.actions.githubusercontent.com
cosign verify "$@" "$REF"
cosign verify-attestation --type slsaprovenance1 "$@" "$REF"
```

Substitute the actual digest for the placeholder. The pair must be repeated for `images/tunnel-gateway@<gateway-digest>` and `images/tunnel-client@<client-digest>`, both under `us-docker.pkg.dev/anthropic-public-registry/`.